`session.status_idle` serves as the exit condition for a client reading events from a Claude Managed Agents (beta) session. The session emits it when the agent has nothing more to do. In Python, with `stream` opened by `client.beta.sessions.events.stream(session.id)`:

```python
for event in stream:
    if event.type == "session.status_idle":
        break
```

It fills the role that `response.stop_reason == "end_turn"` plays in a hand-written Messages API loop.